**Q: I was going to block Claude-SearchBot to keep my content out of AI training. Is that the right bot?**

No, training collection is ClaudeBot's job. Claude-SearchBot serves a different purpose: it is the Anthropic robot that navigates the web and analyzes online content so that search responses for users are more relevant and more accurate.

Disabling Claude-SearchBot stops Anthropic's system from indexing your content for search optimization. The possible cost is that your site becomes less visible in user search results and is represented there less accurately. If your concern is only training, restrict ClaudeBot instead, which signals that your site's future materials should be excluded from Anthropic's AI model training datasets, and leave Claude-SearchBot allowed.